Getting more than 20 pieces of content out of a single uploaded sermon is the core service that one small North American company offers to churches. Its users are pastors and church teams who want to stay in contact with their congregation and reach the surrounding community. That company is Pulpit AI, whose product is built on Anthropic's Claude Platform and is profiled in an Anthropic customer case study.